**Using a different permission mode for a single Claude Code session**

Changing the permission mode for just one session doesn't require editing a settings file. A command-line flag wins over the value stored in `permissions.defaultMode`, and only for the session it starts. That flag is `--permission-mode`. For the no-prompt `bypassPermissions` mode there is an equivalent, `--dangerously-skip-permissions`, which Claude Code disregards when the `permissions.disableBypassPermissionsMode` key is set.